A procurement manager is updating an internal reference sheet that lists each Claude feature alongside the data terms that apply to it. She reaches a new row for the option that turns a Claude artifact into a program with its own icon and window, and she needs to fill in the column for zero data retention.

The entry is "not covered." Anthropic's Claude changelog of November 24, 2026, which announced the beta for installing artifacts as desktop apps on Mac and Windows, states that "installed apps aren't covered by zero data retention." This applies to artifacts installed through "Install as app" in Claude Desktop.

The changelog gives a second limit worth recording in the same row: organizations with HIPAA-ready configurations or hybrid deployments can't install artifacts as apps.